To call Claude through Amazon Bedrock from a Go program with Anthropic's client SDK, the project needs the SDK's Bedrock support. This applies to the `bedrock-runtime` endpoint, where Bedrock serves Claude models with AWS event-stream encoding. The support lives in the `bedrock` package of the Anthropic Go SDK, and running `go get github.com/anthropics/anthropic-sdk-go/bedrock` adds it to the project.